**Can a CI run use only the repo's shared settings?**

Q: We run Claude in CI through the Python Agent SDK. I'd like it to follow the settings committed to the repository and skip whatever personal settings happen to exist on the machine. Possible?

A: Yes. Name just the sources you want in `setting_sources`. With only `"project"` in the list, the Python Agent SDK (`claude-agent-sdk`) loads `.claude/settings.json` and ignores both the user settings in `~/.claude/settings.json` and the local settings in `.claude/settings.local.json`:

```python
import asyncio
from claude_agent_sdk import query, ClaudeAgentOptions


async def main():
    async for message in query(
        prompt="Run CI checks",
        options=ClaudeAgentOptions(setting_sources=["project"]),
    ):
        print(message)


asyncio.run(main())
```

Managed policy is not governed by this list and still loads independently.